A shipping coordinator knows that at least 40 gearbox covers are suspect, that some may already have left the dock, and that nobody has recorded how many bad ones were found. She worries the final report will quietly make all this look settled.

The root-cause-capa skill in the Claude for Manufacturing plugin tells Claude to carry the open questions of an NCR (nonconformance report) forward and never close them by omission. It names three cases, where D2 and D3 are numbered parts of the 8D corrective action report:

- A scope with `qty_suspect_is_minimum` is printed "at least N" in D2 and in the customer pack.
- An `escape_possible` NCR keeps its shipment check open in D3.
- A null `qty_found` stays null with its reason.

If her NCR carries those fields, the scope reads "at least 40" and the shipment check stays open.